**Design note: a collector for the Compliance API Activity Feed across linked organizations**

The collector reads `GET /v1/compliance/activities` with a parent organization key and with keys restricted to individual linked organizations. These feed rules shape its storage and reports.

**Identity.** A sign-in, sign-out or covered setting change is recorded once for the parent, with a copy for each linked organization it applies to. Every copy gets a new `id`, so deduplicating on `id` will not merge a copy with its original. The `organization_id` on a copy identifies the receiving organization. Event totals should therefore not add parent results to per-organization results.

**Sign-in routing.** Copies of `sso_login_succeeded`, `magic_link_login_succeeded`, `social_login_succeeded` and `user_logged_out` land in the member's organizations. For `sso_login_failed` and `magic_link_login_failed`, the recipients are the organizations of whichever member has that email address.

**Setting changes.** Four types fan out to all organizations the setting applies to: `org_sso_toggled`, `org_domain_sso_enforcement_updated`, `org_connector_domain_guard_updated` and `org_compliance_api_settings_updated`. The collector cannot label each such entry in a linked organization a copy, because an organization whose settings page was used for the change has the original. No types beyond these and the sign-in types above are copied.

**Consent.** Queries for `user_consent_recorded` and `user_consent_revoked` yield only activities that carry an `organization_id`. The rule ignores recording date, so querying older time windows does not surface entries that lack one.

**File labels.** For files that members upload to a chat or project, the feed shows Microsoft Purview sensitivity labels, also called MIP labels. The collector can take those labels from the feed.